# Code Review: A Cost Query for Claude Tag in Fast Mode

A teammate maintains an integration with the Claude API's legacy cost report, `GET /v1/organizations/analytics/cost_report` (Claude Enterprise plan, `read:analytics` scope). New work should target `GET /v1/organizations/analytics/cost`. The submitted query parameters were:

```
starting_at=2026-03-01T00:00:00Z
ending_at=2026-04-14T23:59:59Z
products[]=claude_tag
speeds[]=fast
context_windows[]=1M
page=2
```

**`ending_at` is too far out.** One range covers 31 days at most, and this one runs about 45. Split it in two. The end is exclusive, and a timestamp in the final second of a minute counts as the start of the next minute, so `23:59:59Z` here means midnight on April 15. Dropping the parameter would end the range at the earlier of now and `starting_at` + 31 days.

**The product value is misspelled.** Claude Tag (Claude in Slack) is `claude-tag`. The full list is `chat`, `chat_cowork_unified`, `claude-tag`, `claude_code`, `claude_design`, `claude_in_chrome`, `claude_meetings`, `cowork`, `office_agent` and `science`. Leaving the filter off includes every product, and `group_by[]=product` separates them.

**`speeds[]=fast` is correct.** This filter selects the inference mode, either `fast` or `standard`. Comparing the two calls for `group_by[]=speed`.

**`1M` is not a tier.** The context-window pricing tiers are `0-200k` and `200k-1M`. `group_by[]=context_window` reports them separately.

**`page` is not a page number.** It takes the opaque cursor found in the `next_page` field of a previous response, so the first request has none to send.

Corrected parameters for the first half:

```
starting_at=2026-03-01T00:00:00Z
ending_at=2026-04-01T00:00:00Z
products[]=claude-tag
speeds[]=fast
context_windows[]=200k-1M
```